**Why a corporate CA usually works on a Mac without extra setup**

On macOS, an administrator whose proxy inspects TLS traffic normally has nothing to configure in Claude Desktop on 3P (third-party inference) once the corporate certificate authority is in the System keychain. The desktop app relies on the certificate store of the operating system. For the agent, which is the Claude Code engine behind sessions, the app adds the System keychain on top of the bundled CA roots. That trust is needed because a proxy performing TLS interception presents a certificate authority of its own.